Deciding whether a worker is an employee, independent contractor (IC), temp or vendor, with an analysis of misclassification gaps, is handled in claude-for-legal's employment-legal plugin by `/employment-legal:worker-classification`. Getting severance, release, final pay timing and high-risk indicators flagged ahead of a termination decision calls for `/employment-legal:termination-review`. For an offer letter with restrictive covenants that needs checking by jurisdiction for non-compete enforceability, pay transparency and required notices, the command is `/employment-legal:hiring-review`.